**Debugging a failing Claude Code cloud setup script**

*My cloud environment's setup script has a lot of commands and I can't tell which one breaks. Also, one of them is optional. Can I stop it from failing everything?*

Both problems have small fixes. Put `set -x` at the top of the setup script, and you'll see which command failed. For a non-critical command, append `|| true` so that its failure doesn't fail the script.

```bash
set -x
required-command
optional-command || true
```

Here `required-command` and `optional-command` are placeholders for your own steps. Reserve `|| true` for commands that the Claude Code cloud session can do without. When you've fixed the cause, start a new session so the script runs again.